**Streaming and last-message methods in Go, Java and PHP**

The Claude SDK helper for message threads (beta, header `message-threads-2026-08-12`) exposes these pairs:

| SDK | Stream a turn | Finished response |
| --- | --- | --- |
| Go | `thread.SendStreaming(ctx, params)` | `thread.LastMessage()` |
| Java | `thread.sendStreaming(...)` | `thread.lastMessage()` |
| PHP | `$thread->sendStream(...)` | `$thread->lastMessage()` |

The last-message methods never hand back a refusal. After a refused turn they give the response from the turn before it, or nothing if the refused turn was the first. Look in the stream's events to see the refusal.